To let Claude Code carry on with a task while you stay hands-off, launch it with `claude --permission-mode auto`. You can do this with no isolation at all, or run it in a sandbox or container for an extra layer of defense. The mode this selects is auto mode. It works only with a supported model, and it is unavailable if your organization has turned it off.